The head of support at a hotel chain has described her new agent's job in one line and added a sentence to its instructions telling it not to issue refunds. She asks whether that is enough.

According to Anthropic's "Zero Trust for AI Agents" guide, it falls short in two ways. First, approved and prohibited actions should be written down instead of left implicit. An agent permitted to read customer records, summarize information and draft responses has clear boundaries. An agent with vague permission to "help with customer service" does not.

Second, the list must be implemented at a granular enforcement level. The guide distinguishes telling an agent "Don't do this" from prohibiting the action through permissions. She should document each permitted and denied action and then have the refund ability blocked through the agent's permissions.